**I'm new to Inference hooks, and my server logs both `unreadable` and `not_applicable` for uploaded files. Aren't those two ways of saying "no label"?**

They describe different situations. Both are values of `sensitivity_labels.type`, the Microsoft Purview label result in the file frame that Anthropic sends your AI security server when a covered file is uploaded (file checks are in beta, for Claude Enterprise organizations).

With `unreadable`, the file is able to hold a label, yet something in the file itself kept Anthropic from reading one. Its `reason` is `encrypted`, `legacy_binary`, `damaged`, `too_large`, or `null` if none of the others fits.

With `not_applicable`, the file is a kind Anthropic doesn't read labels from, such as an image or a text file. No `reason` field comes with it.

"Anthropic found no label" is a third case: `found` with an empty `labels` list.